If your observability platform accepts only so much content per span, a Claude API OpenTelemetry destination set to **Full content** can be capped to fit. The Claude Console prefills the cap according to the chosen **Provider**, and you can change the number. An empty value means the API sends as much content as it allows. Look in the **Traces** section under **Advanced** for this optional field, **Maximum content size in MB**.